**Owner connection and member connection: linking GitHub to a Claude organization**

Owner connection and member connection are the two default ways to link a GitHub account to a Claude organization on a Team or Enterprise plan. In an Owner connection, an Owner or Claude Ship admin clicks **Connect** or **Add organization** in the GitHub section of the Git providers page, then installs the Claude GitHub App on an organization they own. In a member connection, a member signs in with GitHub, and Claude can link the accounts that member owns where the app is already installed, their personal account included.